**Keeping SKILL.md files short in Claude for Manufacturing**

To stop styling instructions from swelling each SKILL.md file, the Claude for Manufacturing plugin limits a skill's delivery step to one line. That line reads "Render the report using the house artifact style," lists the components the skill draws on, and carries a link written relative to the skill's own folder. The link points to the one file where every piece of CSS and component detail stays, `shared/artifact-style.md`.